**Q: Our model upgrade checklist says "effort values carry over unchanged." Should that line stay?**

Remove it. Effort levels, which set how many tokens Claude spends, don't transfer reliably between model versions.

- **Moving to Claude Fable 5.2 or Claude Mythos 5.2:** run an effort sweep, trying the levels against your own evals, rather than reusing settings from Claude Fable 5.1.
- **Moving to Claude Opus 5.6:** retest your level. A given level doesn't produce the same amount of thinking as on Claude Opus 5.5. The default also matters if you never set effort, because Claude Opus 5.6 defaults to `medium`, one level lower than Claude Opus 5 and earlier Opus models.

A better checklist line is "retest effort on our own evals after every model change."